**Q: Once we've chosen a change, does FDE App give our builders anything to work from, or does it stop at planning?**

It goes past planning, according to the FDE App plugin's listing in the Claude marketplace. The component named "scope" is described as the one that specifies and rolls out a change. The listing names five kinds of output. First come Technical Scopes, which it says a builder can follow. There are also eval plans, meaning evaluation plans, "for anything with AI in it". The remaining three are release gates, rollout and training plans, and checks after go-live. By that description, scope reaches from the written specification a builder uses through to the period after the change has gone live.